One bakery, two Ruby assistants on claude-opus-5-6: the first plans the overnight baking run from pre-orders, and the second chats with customers about opening hours. A failed order lookup should halt the planner at once, whereas the chat should keep going.

Both use the Ruby SDK's tool runner, the beta helper that runs Claude's tools and by default passes errors back to Claude. After `runner.next_message`, each inspects the content blocks of `runner.params[:messages].last`. A block with `is_error` set leaves two choices.

The planner raises an exception, which stops the loop before the next request is sent:

```ruby
if block[:type] == :tool_result && block[:is_error]
  raise "Tool failed: #{block[:content]}"
end
```

The chat assistant logs the error and continues, leaving Claude to handle it:

```ruby
if block[:type] == :tool_result && block[:is_error]
  logger.error("Tool error: #{block[:content]}")
end
```